A DevOps engineer at an online shop wants a long-running process that gives a managed agent the usual shell and file tools plus her own deployment command. The Anthropic Python SDK's self-hosted worker, an async-only `client.beta` feature, does this in one call:

```python
import os
from anthropic import AsyncAnthropic
from anthropic.lib.tools import beta_async_tool
from anthropic.lib.tools.agent_toolset import beta_agent_toolset_20260401

client = AsyncAnthropic()


@beta_async_tool
async def deploy(target: str) -> str:
    ...


await client.beta.environments.work.worker(
    environment_id=os.environ["ANTHROPIC_ENVIRONMENT_ID"],
    environment_key=os.environ["ANTHROPIC_ENVIRONMENT_KEY"],
    workdir="/workspace",
    tools=lambda env: [*beta_agent_toolset_20260401(env), deploy],
).run()
```

`.run()` loops until the task is cancelled. The `tools` argument takes either a list or a function of each session's `AgentToolContext`, the object that holds the working directory and skills. Left out, it defaults to `beta_agent_toolset_20260401(env)`, the standard toolset. That toolset's `bash` tool runs unrestricted commands on the host, so she should start the worker inside a container or other isolation boundary she controls.